**`{"type": "ephemeral"}` with and without `ttl`**

`{"type": "ephemeral"}` is the `cache_control` value for prompt caching in the Claude API. Written alone, it gives the cache entry a time-to-live (TTL) of 5 minutes, the default. Extended to `{"type": "ephemeral", "ttl": "1h"}`, it gives the entry a TTL of 1 hour. These Python blocks show each form on a system prompt:

```python
five_minutes = {
    "type": "text",
    "text": "You are an expert on this large document...",
    "cache_control": {"type": "ephemeral"}
}

one_hour = {
    "type": "text",
    "text": "You are an expert on this large document...",
    "cache_control": {"type": "ephemeral", "ttl": "1h"}
}
```